AdWhispr Ads, a plugin in the Claude marketplace, handles ongoing campaign management as well as launches on Google, TikTok, and Meta. Users can read ad performance, adjust budgets, and pause or resume campaigns. The listing says these actions are done conversationally, meaning the user carries them out by talking with Claude in chat.